An appellate lawyer setting up Claude for brief preparation wants citation checking handed off as a separate small job in the middle of the larger drafting task. She is unsure whether written instructions alone accomplish that. What she is describing is a subagent, a narrowly scoped helper agent that Claude can delegate to mid-task. Anthropic's legal industry guide draws the contrast this way: a skill tells Claude how to do something, whereas a subagent is an agent that runs in its own context window with its own system prompt and tool access. It completes one bounded job and reports back. Checking a citation is one of the guide's examples, along with extracting a clause and auditing defined terms.